For enhanced security, a TypeScript application that calls Claude through Microsoft Azure AI Foundry can authenticate with Azure AD, also known as Microsoft Entra, and do without an API key. The Anthropic SDK for Microsoft Foundry (`@anthropic-ai/foundry-sdk`) supports this approach. The application builds a token provider and hands it to the `AnthropicFoundry` constructor under the option name `azureADTokenProvider`.